**I maintain an MCP server, and a few of our tools still emit older-style schemas. What's my obligation on the server side?**

SEP-1613, the Model Context Protocol (MCP) proposal created on 2025-10-06, put two requirements on servers. They MUST generate schemas conforming to JSON Schema 2020-12 by default, and they MUST include an explicit `$schema` field when using a non-default dialect, meaning any other JSON Schema version.

If your older schemas depend on draft-07, label them, because an unlabeled schema is treated as 2020-12:

```json
{
  "$schema": "http://json-schema.org/draft-07/schema#",
  "type": "object"
}
```

Schemas that conform to 2020-12 need no declaration. SEP-1613 is a historical record of the accepted design, so verify against the current MCP specification and its changelog.